An underwriting manager at an insurer that is already a Verisk customer notices that her team does much of its daily thinking in Claude. She wonders whether Verisk's underwriting material can be reached in that same conversation.

Verisk Underwriting Intelligence, a plugin listed in the Claude marketplace, is built for this. It brings Verisk underwriting content, insights, workflows and functionality into Claude through a conversational experience. Two limits apply. The listing says "select" content, so the plugin carries a chosen portion of Verisk's underwriting offering. It is also for authorized customers, so the manager should establish that her company is one. The plugin's marketplace page carries an "Add to Claude" link, which opens in a new tab.